An intern, Sofia, wrote a loop that collects a session's threads from Claude's beta Managed Agents API on Amazon Bedrock. It crashes on the last batch with a missing-key error, because her code expects every reply to say where the following batch starts.

The reply is behaving correctly. The List Session Threads endpoint (`GET /anthropic/v1/sessions/{session_id}/threads`) returns an optional string called `next_page`, an opaque cursor for the next page of results. It is omitted when there are no more results, so its absence is the signal to stop. Sofia changes the loop to check whether the field exists, pass it as the `page` query parameter if it does, and finish if it does not.

When present, the cursor matches the pattern `^page_[A-Za-z0-9_-]+$`, as in `"next_page": "page_N"`. Because it is opaque, her code passes it back exactly as received.